The timed baseline run ranks last on cost among the three ways of finding where time goes in a Claude API application. It sends real requests, those requests are billed, and so it waits for approval from the person paying. The other two options, the application's own timing logs and its source code, are unbilled and come ahead of it in the cheapest-first order.